Small business owners describe a familiar chore: they pull numbers out of three dashboards and then have to find the story in them on their own. One skill in Anthropic's Small Business plugin cites this as the reason it delivers the story itself, on a single page, and does not treat dashboards as the end product. That skill, which reports on whether growth is working and what to do this week, is growth-pulse.